"Landmines to Set" and "Landmines to Defuse" are two sections of the one-page sales battlecard in the competitive-brief skill of Anthropic's marketing plugin. Landmines to Set are questions to ask prospects early that highlight your advantages. The skill's templates are "How do you currently handle [area where competitor is weak]?", "How important is [capability you have that they lack]?" and "Have you considered [risk that your product mitigates]?" Landmines to Defuse are questions competitors might encourage prospects to ask you, listed with prepared responses.